Kenji, a backend developer at a furniture retailer, keeps one shared HTTP helper for all his Claude API calls. He is adding a function that relabels a connected bucket and needs to know which Anthropic-specific headers the helper should attach.

The function calls Update External Storage, the beta organization endpoint that renames External Storage (a bucket in the organization's own cloud account) or clears its name. It takes two such headers. `anthropic-beta` is an array of beta names, and `anthropic-version` is an optional string. A typical request sends these values:

```
anthropic-beta: efs-2026-10-01
anthropic-version: 2026-10-21
```

The two dates differ and are easy to swap: the beta name ends in `2026-10-01`, while the version is `2026-10-21`. The same pair appears in requests to `api.anthropic.com` and in requests through Claude Platform on AWS.